**Q: I've been doing this a while and assumed install-time settings reach my MCPB server as env vars with some prefix added automatically. What prefix should I read?**

A: None, because there is no auto-prefix. The build-mcpb skill in Anthropic's mcp-server-dev plugin explains that `server.mcp_config` in the manifest of an MCPB bundle holds the literal `command`, `args` and `env` to spawn. The names your server reads are exactly those you write in `env`. Use `${__dirname}` for bundle-relative paths and `${user_config.<key>}` to substitute install-time config:

```json
"mcp_config": {
  "command": "node",
  "args": ["${__dirname}/server/index.js"],
  "env": {
    "ROOT_DIR": "${user_config.rootDir}"
  }
}
```

With that manifest, the server reads `process.env.ROOT_DIR`, which carries the `rootDir` setting chosen at install time.